The signup flow of a patent-diagram captioning service turns on every option for every new business account. Its developer has been asked to add a qualifying step and needs the order of checks and what to save.

Not every customer can get Enterprise Frontier Safeguards (EFS) through a platform on Claude Platform, so eligibility is established when the customer is onboarded. If Anthropic approved the platform's eligibility criteria in writing, the order is:

1. Apply those criteria to the customer first.
2. Record the criteria, the date and the result.
3. If the customer doesn't meet them, also check Anthropic's eligibility list.

A customer who meets the criteria and has a direct agreement with the platform is marked as eligible without the list. None of this applies if Anthropic said that the platform's customers apply directly, because that platform gets no list and marks no one.